**For debugging, I'd like to log what my Managed Agents agent is reasoning about. Will previewing thinking events capture that?**

It won't. Passing `agent.thinking` in `event_deltas[]` on a Claude Managed Agents stream gets you a progress signal meaning "thinking has started", with nothing to read. The stream emits one `event_start` for it and no `event_delta` events afterward. The buffered `agent.thinking` event that concludes the preview carries no thinking content either, so waiting for it doesn't help.

What you can log is that thinking began, and in a UI you can show a "Thinking…" indicator when that `event_start` arrives. Incremental text is available only for `agent.message` previews, which carry the agent's text output.